Hoping to keep the import block short, the developer of a surf-forecast app writes one wildcard import for a Java class that both rewrites an assistant's instructions and passes it a user's question. The rewrite half compiles, while the two types used for the question stay unresolved.

The Claude Managed Agents types in the Java SDK (beta) are split by what they act on. Changing the agent, the stored configuration, uses `AgentUpdateParams` from `com.anthropic.models.beta.agents`. Messaging a session, which is started from an agent, uses two classes from a different package, `com.anthropic.models.beta.sessions.events`:

```java
import com.anthropic.models.beta.agents.AgentUpdateParams;
import com.anthropic.models.beta.sessions.events.BetaManagedAgentsUserMessageEventParams;
import com.anthropic.models.beta.sessions.events.EventSendParams;
```

The split mirrors the calls. `AgentUpdateParams` is passed to `client.beta().agents().update(...)`, and `EventSendParams`, carrying a `BetaManagedAgentsUserMessageEventParams`, is passed to `client.beta().sessions().events().send(...)`.